Vault credentials in Claude Managed Agents (beta) are credentials kept in a vault for sessions to use, and they can include Claude API keys. Being in a vault doesn't excuse such a key from the cleanup of a `limited` cloud sandbox. Keys owned by the organization that runs the session, and keys owned by its trusted organizations, are to be removed in a separate job after their remaining calls move out, vaulted or not. Calls that save vault credentials belong on your own machine, CI or servers, and sandbox code should not archive or delete a vault or vault credential to replace it.